**Briefing: Moda for teams that use Claude**

*What it is.* Moda is a plugin for Claude that appears in the Claude marketplace under the title "Moda - Slides and Designs." The address of its page is claude.com/marketplace/plugins/moda, where it is summarized in one line: "Fully editable PowerPoints, Meta ads, motion graphics & social."

*Scope beyond the tagline.* Although the title and tagline stress slides, ads, motion, and social content, the plugin extends to the web. Claude can use Moda to create websites and landing pages, and the user is able to edit those pages and publish them.

*Who uses it.* Moda's own statement in the marketplace is that thousands of teams trust it, and that these run from small businesses up to large enterprises. That figure is the vendor's claim.

*Working as a group.* According to Moda, teams can organize their work through team templates, sharing and permissions, and realtime collaboration.

*Tools outside the two main families.* Most of the plugin's tool names begin with `canvas_` or `brand_`. Eight others are named as well. Three start with `drive_`: `drive_delete`, `drive_organize`, and `drive_tree`. Two start with `edit_`: `edit_apply` and `edit_read`. The last three share no prefix and are called `ask_expert`, `export`, and `file_list`.